# Worked example: laying out five videos with VideoCanvasManager

The Zoom plugin's Windows example for the Zoom Video SDK arranges video windows in `VideoCanvasManager::UpdateLayout()`. Suppose the parent window's client area, as reported by `GetClientRect`, measures 1200 by 800.

**One video.** `SubscribeToSelf()` runs first. It reads the session from `m_sdk->getSessionInfo()` and the local user from `session->getMyself()`, and quits if either is null. Since no self window exists yet, it makes one through `CreateVideoWindow()`, which uses `CreateWindowExW` to build an `L"STATIC"` child of the parent, styled `WS_CHILD | WS_VISIBLE | WS_BORDER`, at a provisional 320x240. After subscribing the local canvas to that window, it calls `UpdateLayout()`. With `totalVideos` equal to 1, the grid is one cell of 1200 by 800.

**Five videos.** Four remote windows are later added, so `totalVideos` (self plus remote) is 5.

```cpp
int cols = (int)ceil(sqrt((double)totalVideos));
int rows = (int)ceil((double)totalVideos / cols);
```

The square root of 5 rounds up to 3 columns, and 5 / 3 rounds up to 2 rows. Each cell is 400 by 400. Positions come from `row = index / cols` and `col = index % cols`:

| Index | Video | Row | Col | x, y |
|---|---|---|---|---|
| 0 | self | 0 | 0 | 0, 0 |
| 1 | remote | 0 | 1 | 400, 0 |
| 2 | remote | 0 | 2 | 800, 0 |
| 3 | remote | 1 | 0 | 0, 400 |
| 4 | remote | 1 | 1 | 400, 400 |

`SetWindowPos` with the `SWP_NOZORDER` flag moves and resizes each window. The self video holds the top-left cell, and the sixth cell stays empty. Had the count been zero, the function would have returned without positioning anything.